**If I revoke a tunnel's certificate authority by mistake, can I undo it?**

*I'm cleaning up the certificates on our Claude Enterprise MCP tunnel and I'm nervous about removing the wrong one.*

You can recover, but the outage starts at once. When a certificate authority (CA) is revoked, requests fail immediately on any install of the tunnel stack that still uses it. They keep failing until an Owner adds the CA again or you replace it.

Adding it back is an option only when its private key is safe. Never add a CA again if its key could be exposed; replace it instead. An intruder who holds the connect token and a certificate's private key from your tunnel stack can run a proxy that Anthropic trusts and read your requests.